Tomasz maintains an MCP server for a logistics company and wants Claude to know the company's warehouse procedures. His script turned each of the 140 procedures into its own folder of instructions, and he plans to publish them all from one server.

Skills over MCP, built on the MCP Skills extension, lets a server give Claude skills, but the list has a ceiling: 100 skills and 512 KiB per server. The list is what the server returns from `skills/list`, one entry per skill, each with a `uri`, `frontmatter`, and a `resources` array of files with digests and sizes.

Tomasz's 140 entries are over the count. He groups related procedures into shared skills, keeping each procedure as a file that `SKILL.md` names by relative path. Then he measures the list to confirm it stays within 512 KiB, because staying under 100 skills satisfies only one of the two limits.